`environments.delete` and `environments.archive` are the two ways the Ruby SDK takes a Claude Managed Agents environment (beta) out of service. An environment is the object that sessions name through `environment_id:` when they are created. The delete call carries a precondition: it succeeds only if no session references the environment. The archive call leaves the environment in place as read-only, and sessions already using it continue to run.

```ruby
client = Anthropic::Client.new

client.beta.environments.archive(environment.id) # read-only; existing sessions continue
client.beta.environments.delete(environment.id)  # only if no sessions reference it
```